**Where each component goes in a plugin**

Someone packaging extensions for Claude Code places each kind in a set location under the plugin's root. A custom agent goes in `agents/`, for example `agents/specialist.md`. Event handlers go in `hooks/hooks.json`. Definitions of MCP (Model Context Protocol) servers go in `.mcp.json` directly at the root. Agent Skills belong in `skills/`, the location to use for new plugins, and skills written as flat `.md` files belong in `commands/`. The optional manifest is `.claude-plugin/plugin.json`. Together these locations make up the plugin directory structure, and the Claude Agent SDK's plugin `path` points to that root.